# The iteration loop for improving an Agent Skill

Once an Agent Skill's eval outputs have been graded and reviewed, three kinds of signal are available. Failed assertions, the pass/fail checks that an output did not meet, expose specific gaps: a missing step, an unclear instruction, or a case the skill does not handle. Human feedback exposes broader quality issues, such as a wrong approach, poor structure, or a result that is technically correct but unhelpful. Execution transcripts, the logs of what the model did in each run, explain why things went wrong.

Linking these by hand is tedious. The most effective method is to supply all three to an LLM along with the current `SKILL.md`, the skill's instruction file, and request proposed changes. The LLM can find the patterns that run across failures, reviewer complaints and transcript behavior.

That request opens a five-step cycle:

1. Give the eval signals and the current `SKILL.md` to an LLM and ask for improvements.
2. Review the proposals and apply the changes.
3. Rerun all test cases in a new `iteration-<N+1>/` directory.
4. Grade the new results and aggregate them.
5. Review with a human, then repeat.

The cycle ends under any one of three conditions: the author is satisfied with the results, reviewer feedback is consistently empty, or iterations have stopped producing meaningful improvement.

Much of this work can be automated. The `skill-creator` Skill, at https://github.com/anthropics/skills/tree/main/skills/skill-creator, runs evals, grades assertions, aggregates benchmarks and presents the results for human review.